Running sophisticated tasks like retrieval augmented generation (RAG) and data analysis at a fraction of the cost was the benefit Anthropic attached to a technique it announced support for on December 3, 2024. The saving comes from moving knowledge out of a "teacher" model and into a "student" model: Claude 3.5 Sonnet teaches and Claude 3 Haiku learns. The technique is distillation, offered to customers as Amazon Bedrock Model Distillation.